Over a flaky connection, Sunita's field-service agent occasionally receives half of a reference document from a Model Context Protocol (MCP) server. She also wants to know how large a file is before requesting it.

The MCP Skills Extension (SEP-2640, a Final-status proposal created 2026-04-23) answers both needs with `size`. Every item in the `resources` array of a skill (a directory with a `SKILL.md`) MUST carry it: the byte length of the raw content, the same bytes the SHA-256 `digest` covers.

```json
{
  "uri": "skill://pdf-processing/references/FORMS.md",
  "digest": "sha256:e6f7a8b9...",
  "size": 18433
}
```

Her agent, the host, can enforce the extension's limits and decide whether a file is worth retrieving from the entry alone. If a read returns any length other than 18433 bytes, that is a verification failure equivalent to a digest mismatch, even when the digest is never computed, and the content MUST NOT be used.